**Listing what the Addgene plugin provides**

A research software engineer keeps an inventory of every add-on her institute's scientists use with Claude. For each one she records the exact names of the tools it exposes, and a virology group has just asked her to add an entry for its catalog search.

The add-on is the Addgene plugin in the Claude marketplace, which connects an Addgene account to search Addgene's catalog for plasmids and viral preps. Its listing names five tools:

- `get_genbank_url`
- `get_plasmid`
- `get_viral_prep`
- `list_plasmids`
- `list_viral_preps`

The names fall into a pattern she can note in the inventory. Three begin with `get_` and two begin with `list_`. Plasmids appear in `get_plasmid` and `list_plasmids`, viral preps appear in `get_viral_prep` and `list_viral_preps`, and `get_genbank_url` is the one tool without a matching `list_` name. She copies all five into her entry for Addgene.